# Two kinds of "restricted" in Claude Tag, and what each does to an apply

Claude Tag, whose API is in beta for Claude Enterprise organizations, uses the word "restricted" for two separate things. Each affects Anthropic's Terraform provider differently.

| | Restricted runner pool | Restricted compliance configuration |
| --- | --- | --- |
| What it is | A pool stored on a channel or workspace, with a `ccpool_` ID | A configuration such as zero data retention |
| What gets refused | An apply that would change or clear the pool's ID | Channel setup, Bundle attachment, and any setting change |
| Terraform response | Name the pool in `environment_id` | Expect those requests to be refused |

**Runner pool.** The failure is `runner_pool_restricted`, and none of the affected resource's changes are saved. A first apply can trigger it, and so can `settings = {}`. Once an organization owner places a channel or workspace on such a pool, applies keep failing until `environment_id` carries the pool's ID. The channel or workspace data source exposes that ID as `settings.environment_id`.

**Compliance configuration.** Here the refusal covers whole categories of request, while channel removal remains possible. It also reverses the usual removal routine. Ordinarily the API declines to remove a channel while Claude is on, returning `slack_channel_enabled`, and you apply `enabled = false` before trying again. With a restricted compliance configuration, the API removes the channel even though Claude is on. Skip the `enabled` edit: it is unnecessary, and it would be a setting change, which the API refuses.